Papermark is a plugin listed in the Claude marketplace at claude.com/marketplace/plugins/papermark. It connects Claude to a user's Papermark data room, which Papermark describes as a secure workspace for deal documents. The listing summarizes the plugin in one line: "Manage your data rooms and tracked documents from Claude." An "Add to Claude" link appears on the same page.